Objects that were written to a Google Cloud Storage bucket under a different default key stay encrypted with that key, so don't disable it even after the bucket is fixed. This comes up with customer-owned storage for Enterprise Frontier Safeguards (beta) when the default key was changed and Anthropic refused the attach. The repair itself is to apply the setup once more, using the original folder and identical values, after checking that the plan removes nothing. With the key restored, resend the attach request through the Admin API.